**Q: My Claude Code mod hooks `classic.Stop` and `prompt.section`. On my work laptop neither one fires. What's going on?**

The built-in guard, `sec-default@builtin`, is probably loaded. Claude Code loads it ahead of user-installed mods (plugins that run code inside Claude Code) on machines with managed settings or `managed-mcp.json`, and in sessions on a Team or Enterprise `/login`. By default, a user's mod's hooks then don't run on several events, including:

- `classic.<Event>`, such as `classic.Stop`: settings hook events
- `prompt.compose`: the system prompt's list of sections
- `prompt.section`: one system prompt section
- `prompt.context`: context sent with a conversation's first message
- `prompt.attachment`: a message Claude Code adds for Claude, such as a reminder

An administrator can let them run by changing managed settings.